`Credit balance too low · Add funds: https://platform.claude.com/spending/billing` is a message displayed by Claude Code. It appears when an organization holds only the monthly API credits included with a Claude Max, Ultra, or Team plan and sends a request those credits don't cover, such as a Claude Code session. The included credits pay for the Claude API, Claude Managed Agents, the Claude Agent SDK, and the Console playground, but not Claude Code.